**Our admin says she updated the company policy for Claude Code an hour ago, but my session acts exactly as before. Aren't those changes instant?**

Don't count on that. Managed settings, the ones an organization deploys to its users, arrive in a running Claude Code session according to a delivery schedule. Restarting the session is therefore the first thing to try.

After the restart, run `/status` and look at which managed source it names. An organization can have more than one, such as a `managed-settings.json` file and settings delivered from the claude.ai console. If the source shown is not the one your administrator edited, then a managed source with higher priority is the one being applied to your session.